**I've built up a bunch of projects on my Max plan over time. When the redesigned Claude Code projects went into beta, what happened to the ones I already had? And could I get in sooner?**

At launch, nothing changed for them. When the redesigned Claude Code projects entered beta on September 17, 2026, Anthropic said existing projects on Pro and Max would stay as they were for the time being and would be upgraded later. For people who wanted earlier access, Anthropic offered a waitlist. The beta itself opened to select Pro and Max Claude Code users, with more joining over the following week.